An email with a link to the new organization arrives after Anthropic's partner Goodstack has confirmed and approved the applicant's school or district affiliation. Before that check, the administrator states that they are authorized and agrees to the US K-12 Data Processing Agreement, the US K-12 Public Sector Addendum, and the US K-12 Terms of Service. These are the first two steps in creating a Claude for Teachers organization, and they begin at claude.ai/k12districts.